# On-call runbook: the chat tag column after a rollout

**Applies to:** reports from the Usage and Cost Analytics API (beta, header `analytics-usage-cost-2026-08-24`) that show chat and session tags. These tags are set on individual chats and sessions in Claude apps, and their values come back under `tags.claude_apps`.

**Alert 1: the column is empty on every row.** Treat this as a setup problem and work through three items:

1. Confirm that the request groups by `tags.claude_apps[<key>]`, with your tag key in place of `<key>`.
2. Confirm that the code reads from `claude_apps` and spells the tag key the way it's stored.
3. Confirm that the tag is allowed on chats and sessions.

**Alert 2: the column is empty on some rows, although the tag is required.** Close the alert. A required tag still produces rows whose value is `null`. Those rows include usage from any chat or session that had no value for the tag, and every incognito chat belongs to that group.

**Alert 3: a value begins with `anthropic:unknown`.** This differs from an empty value. A member's Claude app did send something, but what it sent matched none of the values defined for the tag. To find the people who can tell you the intended value:

1. Copy the text exactly as the row shows it.
2. Send a new request that filters by that text.
3. Group the new request by `actor`, replacing the grouping by tag.
4. Ask the people in the result which value they meant.

When you hand the ticket over, record which of the three alerts fired. Only the first points at the request, the code, or the tag's settings.